# `claude_code.lines_of_code.count` and `/plugin` additions in Claude Code 2.1.172

`claude_code.lines_of_code.count` is one of Claude Code's OTEL (OpenTelemetry) metrics. In version 2.1.172, released June 10, 2026, it received a `model` attribute. The `/plugin` command also changed in that version: browsing the plugins of a marketplace now came with a search bar. Both were listed as additions in the same release.